Anthropic's research paper on Clio gives detailed information on two subjects: Clio's architecture and the privacy evaluations that Anthropic carried out on it. Clio is Anthropic's system for aggregated, privacy-preserving analysis of how its products are used. The paper also describes the different version of Clio that Anthropic uses to improve its safety systems.